A build bot's tests have just finished while Claude was paused for them. The developer isn't sure whether to end the pause in one message and deliver the test output in another.

Both go together. With async tools on the Claude API (on a model that supports them), Claude's `wait` call gets an ordinary `tool_result` in the next `user` message. Late results, the outputs of earlier slow calls, belong in that same message:

```json
{
  "role": "user",
  "content": [
    { "type": "tool_result", "tool_use_id": "toolu_02", "content": "A result arrived." },
    {
      "type": "tool_result",
      "tool_use_id": "toolu_01",
      "content": "227 passed, 1 failed: test_login"
    }
  ]
}
```

Here `toolu_02` is the wait call and `toolu_01` is the earlier test call. The answer to a wait call can't be a running result, so it never carries `"status": "running"`.